Sven has two small puzzles after updating Claude Code. His company's MCP server uses OAuth but does not offer Dynamic Client Registration, and he wants to know whether that is supported. And when he accepts a plan in plan mode, the choice to clear the context has disappeared.

Both trace to Claude Code 2.1.81. That version updated MCP OAuth to support Client ID Metadata Document, known as CIMD or SEP-991, for servers without Dynamic Client Registration, which is the kind of server Sven has.

It also changed plan mode to hide the "clear context" option by default. The option was hidden, not removed, and Sven can restore it with this setting:

```json
"showClearContextOnPlanAccept": true
```